`open_telemetry={"propagation": False}`, passed to the Anthropic Python client, stops the SDK from adding trace context and baggage headers to its requests. The SDK goes on emitting OpenTelemetry spans. Use it when your HTTP client instrumentation already sends those headers.

```python
from anthropic import Anthropic

client = Anthropic(open_telemetry={"propagation": False})
```

Propagation is on by default, and every SDK except C# offers the option. Passing `open_telemetry` overrides all `ANTHROPIC_OPEN_TELEMETRY*` environment variables, so nested keys that you omit fall back to their defaults.